**Q: How can I see where a Vouch run stands and how much budget is left?**

Use vouch-status, the Vouch plugin component that prints a compact status dashboard for a vouch project. The dashboard covers five things: the current run's progress, a phase breakdown, the last N runs, the budget balance, and the latest adversary survival rate. The adversary in that last figure is Vouch's claim checker, vouch-adversary. There is no need to wait for a run to end, because vouch-status is useful at any point during or after a run.